Priya is writing a master's thesis on urban beekeeping. She keeps a desktop folder called "upload first" with six papers and her outline, and she drags all of them into Claude whenever she begins a new conversation. It costs her a few minutes each session, and sometimes she forgets a file.

The fix is a Claude project and its knowledge base, the collection of documents uploaded to the project. Claude references those documents across all chats within that project, so each file goes in once and never needs re-uploading. Priya creates a project for the thesis, adds the papers and the outline to the knowledge base, and opens her new chats from inside the project. Each of those conversations automatically has access to the knowledge base, and each also follows the project instructions, the directions she has saved for how Claude should respond.